**Auto mode and the fallback model chain**

Auto mode in Claude Code limits which entries of a fallback model chain (the ordered backup models set with `--fallback-model` or `fallbackModel`) can be used. In auto mode, Claude Code skips any model in the chain that auto mode doesn't support. The same skipping happens in plan mode while the classifier reviews commands. Anyone who uses either mode should include a supported model in the chain.